**Q: People at Code with Claude kept saying agents can "dream." What does that mean for Claude Managed Agents?**

Dreaming is a batch job. It reads an existing memory store and past session transcripts, runs a model over them, and writes distilled memories into a new memory store. A memory store is a persistent store that an agent can read from and write to across sessions. Anthropic's "Agents that remember" workshop (Code with Claude 2026, Workshop W3) describes Dreaming as turning raw conversation history into structured recall, so that the agent improves from its own transcripts. The workshop introduces it after first attaching a live memory store, and its setup requires your organization to be opted into the research preview.